# Worked example: one team's daily fast-mode cost on Claude Enterprise

An administrator at a Claude Enterprise organization maintains a job built on the legacy endpoint `GET /v1/organizations/analytics/user_cost_report`, using an API key with the `read:analytics` scope. The goal is daily cost per person for July 2026, limited to one RBAC (role-based access control) group and to fast inference mode.

**Range.** The inclusive `starting_at` is `2026-07-01T00:00:00Z`, a timezone-aware RFC 3339 value. It is past the earliest allowed start, `2026-01-01T00:00:00Z`. The job must run while July 1 is no more than 456 UTC days in the past, a condition that applies to the first page. Because `ending_at` is exclusive, `2026-08-01T00:00:00Z` captures all of July, and the span is exactly the 31-day maximum. Writing `2026-07-31T23:59:59Z` would mean the same thing, since the last second of a minute counts as the start of the next minute.

**Buckets.** `bucket_width=1d` yields one row per person for each day with usage. Normally `ending_at` could be omitted and would default to the earlier of now and 31 days after the start, but setting `bucket_width` makes it mandatory. Daily rows count toward `limit`, so the job raises the page size.

**Filters.** `speeds[]=fast` keeps fast mode and drops `standard`. `models[]` and `products[]` are unset, so all models and products are included. `rbac_group_ids[]` takes a tagged ID (`rbac_group_...`) or a bare group UUID.

```
GET /v1/organizations/analytics/user_cost_report?starting_at=2026-07-01T00:00:00Z&ending_at=2026-08-01T00:00:00Z&bucket_width=1d&speeds[]=fast&rbac_group_ids[]=<group ID>&limit=1000
```

**Reading the result.** Group membership is judged on the UTC day the usage occurred. Someone who joined the group on July 15 matches only for days of membership. Usage with no group attribution never matches.